**Q: We're pinned to an older Python Agent SDK, below 0.2.140. A teammate says `maxResultSizeChars` is off the table until we upgrade. True?**

That depends on how old the pin is. In the Claude Agent SDK for Python, the typed `maxResultSizeChars` field on `ToolAnnotations` does require version 0.2.140 or later. On versions 0.1.55 through 0.2.139, though, you can still pass `maxResultSizeChars` as a keyword argument:

```python
from claude_agent_sdk import ToolAnnotations

hints = ToolAnnotations(maxResultSizeChars=100000)
```

`ToolAnnotations` is the object given to the `annotations` argument of `tool()`. The value is the number of characters, up to 500,000, that Claude Code keeps of the tool's text result inline in the conversation instead of saving it to a file, and it doesn't affect results that contain images.